**Memo to a new admin: what the Bundle repositories API won't do for you**

You now hold our Enterprise Admin API key for the Claude Tag API, the beta interface that Claude Enterprise organizations use to manage Claude Tag. With it you can read and replace the GitHub repositories on a Claude Tag Bundle, which is how Claude gets each team's code in Slack. Every Bundle has a list for write access, `repositories`, and another for read-only access, `read_only_repositories`. Four boundaries come up often.

First, the lists understate access. You could send an empty list for each and read back nothing, yet the Bundle might still reach repositories that neither list shows, such as those of a personal account. When someone asks what a Bundle lets Claude touch, say that the lists are a partial answer.

Second, you can't freeze them. Colleagues can change the lists in claude.ai, and their change holds if it comes after yours.

Third, adding repositories isn't open to every organization. Those with restricted changes can't do it.

Fourth, a Bundle may be out of the API's reach entirely. Some change only in claude.ai, so go there to edit them.

One more point concerns read-only access. Moving a repository into `read_only_repositories` settles the matter for that Bundle alone: Claude can still write to it in any channel where another Bundle grants write access.